**`drop_block` versus `error`: quick reference**

`drop_block` and `error` describe what the Claude API does when an application has rewritten earlier turns of a conversation with a preserved-thinking model, such as Claude Fable 5.2 or Claude Haiku 5.5. Preserved thinking requires each replayed `thinking` block to match the conversation that produced it. Under `drop_block`, the reasoning that follows the edit point is lost. Under `error`, the request itself fails. Neither outcome reaches an application that leaves everything it has already sent unchanged, including changes made indirectly; for such a client the check is never noticeable.